Ines works as a paralegal by day and takes law classes at night. After answering a long run of setup questions about her courses, she wants to open the file where the answers ended up.

The cold-start-interview skill of the law-student plugin, from Anthropic's claude-for-legal repository, writes the completed practice profile to this path:

```
~/.claude/plugins/config/claude-for-legal/law-student/CLAUDE.md
```

It creates the parent directories as needed, so she does not have to make the folders herself. The profile includes a section headed `## Who's using this` and another headed `## Available integrations`. Its structure comes from a template, which the skill uses as the section scaffold:

```
${CLAUDE_PLUGIN_ROOT}/CLAUDE.md
```

The two files share a name but have different jobs. The one in the plugin root supplies the layout, and the one at the config path holds the answers Ines gave.